**Storing and searching ticket embeddings**

Retrieving similar training tickets for a Claude prompt requires a place to keep embeddings and a way to search them. The needed state is small: a list of embeddings, a list of metadata, a dictionary serving as a query cache, and a database file at `./data/vector_db.pkl`. Embeddings come through a `voyageai.Client`, whose key is either passed in or read from `VOYAGE_API_KEY`. The Claude Cookbook guide "Classification with Claude" packages all of this in a Python class called `VectorDB`.

```python
if api_key is None:
    api_key = os.getenv("VOYAGE_API_KEY")
self.client = voyageai.Client(api_key=api_key)
```